Seeing every platform configured for one wallet in TRES Finance takes only the wallet's `internalAccountId`. Adding `platform` to that narrows the answer to the single per-wallet override on that chain or exchange. Dropping the wallet and keeping just `platform` widens it again, to the platform-wide settings plus every per-wallet override for that platform, and passing nothing at all lists all stored platform settings. These four combinations describe how the `platformSettings` query in the TRES MCP GraphQL API treats its arguments.